**Finding pending or rejected `.mcp.json` servers**

A server defined in a project's `.mcp.json` may still be waiting for approval, or it may have been rejected. Claude Code can list the MCP (Model Context Protocol) servers in either state, with advice on the next step for each. This listing was added on December 17, 2026, in release 2.1.352, to the `/mcp` command.

```
/mcp
```